The ledger table at a tile distributor has an `is_final` column, and the developer wants to know on which day of the next month to flip it for Claude spending.

No such day exists for the cost and usage endpoints of the Claude Enterprise Analytics API. Data is typically available within 4 hours of the underlying usage but might take up to 24 hours. Values can change later, and there is no fixed date after which a month's values are final. An "as of" column fits better than a final flag: store the `data_refreshed_at` timestamp from each response, and when requesting recent days again, replace the stored rows instead of merging them so that no cost is counted twice.

These endpoints apply to usage-based Enterprise plans and reflect usage credits only on seat-based plans. They are legacy and remain supported; new integrations should use the Usage and Cost Analytics API.